**Where a Claude Tag setting doesn't fully predict Claude's behavior**

A successful read from the Claude Tag API (beta, Claude Enterprise organizations only) reports a channel's settings, yet four cases exist in which activity in Slack can differ from a literal reading of the JSON. Monitoring built on the API should allow for each.

*Replies without a mention.* Setting `reply_mode` to `{"type": "mention_only"}` (**Only when @-mentioned**) has Claude reply when a person @-mentions it. An unmentioned reply isn't necessarily a fault. Claude can post one in a thread that it already belongs to, and in a code channel, meaning one started from another channel, it answers a person's messages with no mention.

*Messages without a session.* Under `{"type": "thread"}` (**Start a thread session for every top-level message**), each new top-level message from a workspace member gets a session in a thread beneath it. Despite "every" in the label, some messages start none.

*Restrictions without a guest.* The guest policy normally covers everyone in a channel while a Slack guest is in it. When the channel is shared through Slack Connect or across an Enterprise Grid, the guest restrictions can be in force with no guest present.

*A `true` that Claude might not follow.* One Slack channel can be set up under several workspaces of an Enterprise Grid, and `enabled` is the only setting that crosses between them. Suppose the channel and its own workspace both leave `enabled` unset, while another Grid workspace stores `true` for that channel. That `true` overrides the organization's Slack defaults, and a read with inherited values returns it. In channels shared across workspaces, though, Claude might follow the Slack defaults alone, and no response shows when it does.